A robotics lab already runs its agent's commands on a workstation inside the lab network. An MCP server for the parts inventory lives on that network as well, and the developer would prefer not to set up a separate route for Anthropic to reach it.

Because the lab uses a self-hosted sandbox in Claude Managed Agents (beta), there is an alternative to an MCP tunnel, the feature that lets Anthropic reach MCP servers in your network. The developer can wrap the MCP server as custom tools and have the environment worker serve them. That worker is the process on the lab's workstation that runs each tool call Claude requests and posts the result back. With the inventory server wrapped this way, no tunnel is needed. Tool inputs and outputs still flow to Managed Agents on Anthropic's side so that the model can see the results.